**How to Phrase Requests When Moving to OpenTelemetry with the Honeycomb Plugin**

Several skills in the Honeycomb plugin, available in the Claude plugin marketplace, are listed with trigger phrases, which are example wordings of the requests each skill covers. The steps below show one possible order for a team adopting OpenTelemetry, often shortened to OTel. Steps that do not apply can be skipped.

1. **Review the principles.** The observability-fundamentals skill explains how instrumentation connects to debugging. It also takes in wide events, high cardinality, the core analysis loop, and events vs metrics vs logs, which together form the skill's first principles of observability.

2. **Leave Beelines, if the code uses them.** Honeycomb Beelines have End of Life status. Asking to "replace Beelines", "migrate from Beelines" or "migrate to OTel" corresponds to beeline-migration, the skill for migrating from Beelines to OpenTelemetry.

3. **Set up the SDK and send data.** The phrases "set up OpenTelemetry", "instrument my app" and "add tracing" correspond to otel-instrumentation. This skill covers setting up the OpenTelemetry SDK and getting data to Honeycomb.

4. **Add custom instrumentation.** The same otel-instrumentation skill covers this work too, and "add custom spans" is one of its trigger phrases.

5. **Instrument LLM calls, if the application makes them.** GenAI/LLM applications have their own skill, otel-genai-instrumentation, for OpenTelemetry instrumentation aimed at Honeycomb. It includes agent failure detection and content capture. The matching requests are "add tracing to LLM calls" and "instrument my GenAI app".